**Does the social studies mapping in the k12-lesson-differentiation skill control how the pages are laid out?**

No, it does not set layout. In the anthropics/k12-teacher-skills repository, the social studies reference for `k12-lesson-differentiation`, a skill that adapts an existing lesson into below, at and above proficiency tiers, includes a mapping of fields. Every path through the skill writes that mapping into a file named `differentiation.json`, at the step labeled 5a. Apart from that, the mapping decides two things: what the content is and which page carries it. The reference's own words are that it "decides content and which page carries it, never layout."